Sharing of plan-included API credits covers the whole linked Claude Console organization. Usage of the Claude API, Claude Managed Agents, the Claude Agent SDK, and the playground all comes out of the same balance from the Claude Max, Ultra, or Team plan. A project whose spending needs a cap should get its own workspace, with a spend limit set on that workspace.